**Model selection keys in Claude Desktop on 3P**

Six Connection-category keys manage model selection in Claude Desktop on 3P (third-party). Each is shown with its name in the app:

- `modelDiscoveryEnabled`: Model discovery
- `inferenceModels`: Model list
- `deniedModels`: Disabled models
- `modelPrefer1mContext`: "Use 1M wherever it's available"
- `defaultModelEffort`: Default model effort
- `alwaysStartWithDefaultModel`: Always start with the default model

Every one of these keys carries the Admin Console badge, so it also works with Admin Console deployments.